Getting GitHub's signed JWT onto disk comes before any Claude API call in a GitHub Actions workflow that uses Workload Identity Federation (WIF). A shell step calls the runner's request URL, presents the runner's request token as a bearer credential, and appends the audience as a query parameter. Then `jq` extracts the `value` field into the file that `ANTHROPIC_IDENTITY_TOKEN_FILE` names:

```bash
curl -sS -H "Authorization: Bearer $ACTIONS_ID_TOKEN_REQUEST_TOKEN" \
  "$ACTIONS_ID_TOKEN_REQUEST_URL&audience=https://api.anthropic.com" \
  | jq -r .value > "$ANTHROPIC_IDENTITY_TOKEN_FILE"
```

The step depends on the workflow's `permissions` block, which grants `id-token: write` together with `contents: read`.